**Decision guide: left click, double-click or drag in the Claude Messages API**

Three actions in the Claude Messages API's `computer` toolset are compared here. Positions are (x, y) pixel coordinates, with x measured from the left edge and y from the top edge.

**One click is needed.** `ComputerLeftClickInput` clicks the left mouse button at the specified coordinate. Leaving out `coordinate` makes the click land wherever the cursor currently is.

**Two clicks are needed.** The fitting block is `ComputerDoubleClickToolUseBlock`, identified by `name: "double_click"` and `toolset_name: "computer"`. Its `ComputerDoubleClickInput` double-clicks the left button and follows the same fallback rule: with a `coordinate` it acts at that point, and without one it acts at the current cursor position.

**The cursor must be dragged between two points.** The `left_click_drag` action, carried by `ComputerLeftClickDragToolUseBlock` with a `ComputerLeftClickDragInput`, clicks and drags from `start_coordinate` to `coordinate`. Here `coordinate` is the destination. Each of the two fields is an array of exactly two numbers, and neither is marked optional.

```json
{"start_coordinate": [100, 200], "coordinate": [400, 200]}
```

This input drags from a point 100 pixels from the left edge to a point 400 pixels from the left edge, both 200 pixels from the top.

**A key must stay down during the drag.** `ComputerLeftClickDragInput` accepts an optional `text` field, a string or null, naming a key combination to hold down while the action runs. Example values are "ctrl", "shift" and "ctrl+shift".

```json
{"start_coordinate": [100, 200], "coordinate": [400, 200], "text": "shift"}
```